For a blog series comparing JSON parsers, a writer has an agent install each library in six languages and time it. He wants to confirm that a restricted sandbox can fetch them all without a hand-built list.

In a Claude Managed Agents (beta) cloud environment with `limited` networking, `allow_package_managers: true` adds these registries, among other hosts:

- Rust: `crates.io`, `index.crates.io`, `static.crates.io`, `static.rust-lang.org`
- Python: `pypi.org`, `files.pythonhosted.org`
- PHP: `packagist.org`, `repo.packagist.org`
- Node.js: `registry.npmjs.org`, `registry.yarnpkg.com`, `nodejs.org`
- Ruby: `rubygems.org`, `index.rubygems.org`
- Go: `proxy.golang.org`, `sum.golang.org`

The Go hosts are more restricted than the rest, since they accept only some `GET` and `HEAD` requests. Anthropic maintains the list and can change it. Should the agent process untrusted input, a successful prompt injection could use an allowed host to copy files out of the sandbox.